**Failed replies behind a Claude Code corporate launcher**

Replies can fail in Claude Desktop on 3P (third-party deployments) when the launcher that starts Claude Code provides no credential or drops the base URL. The fix is a launcher that supplies something like `ANTHROPIC_AUTH_TOKEN` and either preserves `ANTHROPIC_BASE_URL` or points it at the gateway. Stopping users from switching the launcher off takes a value in both the MDM profile and every bootstrap server that profile names, plus `disableDeploymentModeChooser` if the profile goes beyond app-behavior keys. The key being locked is `claudeCodeProcessWrapperEnabled`.